**Picking a starting point for long conversations**

Suppose a Claude API assistant runs for many turns and its history keeps expanding. If there is no particular need to decide which pieces are dropped, server-side compaction is the strategy to reach for, as it is in most use cases. If the requirement is narrower, for instance removing only stale tool output while leaving other content in place, more granular control is needed. That granular, content-specific clearing is what context editing (beta) provides.